Enterprise Frontier Safeguards (EFS), in beta on Claude Platform, is open to eligible organizations only. An organization that Anthropic hasn't approved has to apply for EFS before anything else. Access also comes with a limit on use: EFS is for the organization's internal use only, unless Anthropic approves the company to offer EFS to its customers.